During a model migration, a newsroom's Claude-powered photo-caption writer scores each new caption by how closely it matches a stored reference. The current model wins comfortably. Then an editor mentions that the references were saved from that same model's earlier output.

This explains why the score can't be trusted. In an eval of a Claude app, the expected outputs are called gold, and reference-match scoring grades an output against them. When the gold came from a model under comparison, especially the incumbent in a migration, reference-match scoring rewards imitation of that model.

Two fixes exist. The preferred one is different grading: a rubric judge that scores captions against stated criteria, or a pairwise judge that compares two outputs. Otherwise, a person verifies a sample of the gold first. In either case the bias should be stated openly to the app's owner.